# Deployment Runs in Claude Managed Agents

A deployment run is the record that Claude Managed Agents keeps of one execution of a deployment. The Claude API represents it as a `BetaManagedAgentsDeploymentRun` object. The record is persistent and append-only, and each object covers exactly one execution.

Its scope is narrow. A run states whether creating a session succeeded or failed. It contains no lifecycle tracking for that session, so it cannot tell you what the session did after creation.

## Fetching one run

The beta endpoint Get Deployment Run retrieves a single record:

```
GET /v1/deployment_runs/{deployment_run_id}
```

The only path parameter is `deployment_run_id`, a string that uniquely identifies the run. The identifier in the path belongs to the run itself. The deployment's identifier is a separate value that appears in the response as `deployment_id`.

## Shape of the record

The example 200 response has eight top-level fields:

- `id`
- `agent`
- `created_at`
- `deployment_id`
- `error`
- `session_id`
- `trigger_context`
- `type`

The `type` field holds the value `"deployment_run"`. The `agent` field is a nested object rather than a plain string. It carries an `id`, a `type` of `"agent"` and a `version`:

```json
"agent": {
  "id": "agent_011CZkYqphY8vELVzwCUpqiQ",
  "type": "agent",
  "version": 1
}
```

Code that needs the agent's identifier therefore reads `agent.id`, and code that needs the version reads `agent.version`. The top-level `id` and `type` are different fields from the `id` and `type` inside `agent`.